A hotel group runs each regional brand as its own child organization. An analyst wants Cowork cloud session counts for two brands only, and her script currently downloads everything and throws most rows away.

The Compliance API can do that narrowing itself. `GET /v1/compliance/apps/sessions/remote` lists remote sessions, the Cowork sessions that run in Anthropic-managed cloud environments. With no organization filter, it enumerates every child organization the API key may read, which explains the surplus rows. The `organization_ids[]` query parameter restricts the list to the child organizations named, and one request accepts as many as 500 values:

```http
GET /v1/compliance/apps/sessions/remote?organization_ids[]=<ORG_A>&organization_ids[]=<ORG_B>
```

When she later needs the group-wide picture again, she leaves `organization_ids[]` out of the request.